Run-to-run variance in a Claude API eval is the movement of scores between repeated runs, and part of it can be unrelated to the system under test. Four sources of that unrelated part are unseeded randomness, unordered iteration that reaches the model or the grader, paths that depend on a timestamp, and stochastic simulators without a fixed seed. Pinning seeds and sorting order-sensitive data are the standard remedies in the harness.